The AWS configuration file on a developer's machine names a region, yet her C# warehouse-scanner service doesn't pick it up when it calls Claude on Amazon Bedrock's `bedrock-runtime` endpoint. She installed the Anthropic C# SDK's Bedrock package this way:

```bash
dotnet add package Anthropic.Bedrock --version 0.14.1
```

That version can't use the region from the AWS configuration file, so she has to set the `AWS_REGION` environment variable. The version itself is the right one for Claude models numbered 4.6 or lower: it predates API version `2026-10-21`, which those models don't support on Bedrock.

Two more details apply to her project. If it also references the `Anthropic` package, that package must stay below version 13. And the example that lists available models needs AWS's Bedrock client as well:

```bash
dotnet add package AWSSDK.Bedrock
```